**The drop rule for screened configurations**

The drop rule is applied after the quick first pass of a Claude latency sweep, where each configuration is a model, effort and thinking combination. It removes a configuration in two cases. In one, quality is under the bar by more than the margin set in the decision rules. In the other, three things hold against a second configuration: it is slower by more than the noise (the gap between two side-by-side baseline runs), its quality is no better, and its cost is no lower.